**I passed our marketplace's name, `engineering-tools`, in the URL and got a 400. I figured an unknown marketplace would be a 404?**

The path needs the marketplace's ID, not its name, and the Claude Enterprise Plugins API treats the two failures differently. A `marketplace_id` that lacks the `marketplace_` prefix returns `400`, which is what happened with `engineering-tools`. You get `404` when the value carries the prefix but does not resolve, or when it belongs to another organization.

To find the right ID, list the marketplaces, here with the Python SDK and a key that has the `read:plugins` scope:

```python
client = anthropic.Anthropic()

marketplaces = client.organization.plugin_marketplaces.list(owner_type="organization")

for marketplace in marketplaces:
    print(f"{marketplace.id}: {marketplace.name}")
```